**Q: I run intake at a plaintiff firm and the phones never stop. Does Eve Legal do anything before someone becomes a client?**

Yes, Eve Legal's Claude-powered platform works at the intake stage as well as on open cases. According to Anthropic's case study on the company, Eve transcribes the calls coming into a firm's call center and scores each one, so intake teams know immediately which cases they can help with. Eve also uses voice agents that answer, prioritize, and sign potential clients automatically. Call scoring informs the intake team's decisions, and the voice agents deal with prospective clients directly.